**Keeping an ID out of a trivia game's source**

A quiz-night app generates trivia questions with Claude Platform on AWS. Its developer runs a staging copy and a live copy in different workspaces, and she edits a hard-coded ID by hand before every deploy.

The Anthropic TypeScript SDK's client for this platform is `AnthropicAws`, which is available in beta. It comes from its own package:

```bash
npm install @anthropic-ai/aws-sdk
```

`AnthropicAws` accepts the workspace in either of two ways. One is `workspaceId`, passed to the constructor, which is where her hard-coded value sits today. The other is the `ANTHROPIC_AWS_WORKSPACE_ID` environment variable. She can remove the constructor value and set that variable differently in staging and in production, so the same code runs in both. Amazon Bedrock is a separate integration whose clients come from `@anthropic-ai/bedrock-sdk`.